**Q: We've played with the demo in defending-code-reference-harness. What does a real run on our own codebase look like, start to finish?**

Anthropic's guide "Using LLMs to secure source code" (May 27, 2026) recommends this sequence. Pick a service or package. Bootstrap a threat model, which decides what counts as a vulnerability, from the code and docs, and go through the interview. Invest in building a sandbox of your environment, where agents are isolated and exploits can be proven. Scan the code, then verify the findings with an independent agent. Triage them by your own criteria and review everything rated high and above. Patch what needs fixing. After that, re-scan periodically.